**Letting Claude answer through a Claude Code channel**

A chat bridge must carry messages in both directions, while an alert forwarder only needs to carry them inward. In Claude Code channels (research preview), where an MCP server pushes outside events into a session, the first kind is called a two-way channel. To give Claude a path for outgoing messages, the server exposes an ordinary MCP tool that Claude can call. That tool is known as the reply tool.